**`WebFetchToolResultErrorCode` in the Claude Messages API**

`WebFetchToolResultErrorCode` is the Claude Messages API type that enumerates the error codes for a web fetch tool result. It has ten possible values. The reference spells out three in the type's signature and counts the remaining seven:

```
WebFetchToolResultErrorCode = "invalid_tool_input" or "url_too_long" or "url_not_allowed" or 7 more
```

The three named values are therefore only part of the full set.